**My agent trims old turns client-side to save tokens. I followed Anthropic's cost guide, so am I covered?**

Not necessarily. The client-side prune recipes in Anthropic's cost guide, and those in the cookbook, do not account for preserved thinking. An edit that one of those recipes shows is therefore not proof that the edit is valid on the Claude API. The authority on which conversation-history edits are valid is the Preserved thinking page. Compare your trimming logic with that page before relying on it, and if a recipe and the Preserved thinking page disagree about a history edit, follow the Preserved thinking page.